**Q: I set a Google Cloud region for the 5.5 models in Claude Code a while back. I assume I have to configure regions all over again for 5.6?**

No. Claude Code 2.1.354 made the 5.6 models, Claude Opus 5.6 and Claude Sonnet 5.6, use the region you set for 5.5 on Google Cloud's Agent Platform (Vertex). If that region lacks the 5.6 models, Claude Code stays on 5.5.

The inherited region applies unless you set a region variable specific to 5.6. There is one for each model: `VERTEX_REGION_CLAUDE_5_6_OPUS` for Opus 5.6 and `VERTEX_REGION_CLAUDE_5_6_SONNET` for Sonnet 5.6. Set one of them when you want that model somewhere other than your 5.5 region.